**Q: My understanding is that enterprise controls like audit logs only cover some of Claude's financial services tools, and the plugins and agent roles sit outside them. Is that right?**

Anthropic says otherwise. In its guide to Claude for the financial industry, Anthropic states that all of the Claude ecosystem for financial services runs on the enterprise controls that regulated firms require. That ecosystem includes connectors, plugins, partner MCP (Model Context Protocol) apps, and ten pre-built agent roles, so the statement covers the plugins and agent roles too. The controls Anthropic names are SSO (single sign-on), SCIM (System for Cross-domain Identity Management), audit logs, custom data retention, and ISO/IEC 42001:2023 certification. The guide presents these five as included among the controls, not as a complete list.